**Choosing a model for an instructions-only or examples-backed skill**

A custom skill that encodes a style or formatting rule for Claude may need nothing beyond instructions. For that shape, look at `brand-guidelines` in Anthropic's skills repository, which consists of a lone `SKILL.md` without scripts or reference files. When Claude should also refer to sample documents, the pattern is an `examples/` folder that `SKILL.md` directs Claude to. The repository's skill built that way is `internal-comms`.